Hoping to shrink requests, the author of a home-brewing advisor deletes Claude's reasoning from earlier replies before resending the conversation. The measured size does not move, and she suspects a bug in her code.

The model she uses may explain it. Claude's reasoning travels in `thinking` blocks inside assistant turns, and models differ in how they treat old ones. On Claude models that keep only the last turn's thinking, the API strips thinking blocks from previous assistant turns, so they never add to input tokens, and removing them by hand changes nothing in the count. Thinking in the current assistant turn still counts.

The token counting endpoint shows this before anything is sent: `client.messages.count_tokens` in Python takes `model`, `thinking` and `messages` and returns `input_tokens`. The result should not be carried over to models that keep all prior turns, where previous thinking blocks do count.